To find out what you can run in your own Claude Code setup, enter `/` on an empty prompt: the list covers built-ins plus custom entries and those supplied by plugins or MCP (Model Context Protocol) servers. `/help` gives a list as well. Some entries differ depending on platform and plan. A team adds its own by writing a skill in `.claude/skills/<name>/SKILL.md`, and the legacy `.claude/commands/` location continues to work. Any input beginning with a slash, built-in or custom, is called a command.